**`Anthropic\Messages` and `Anthropic\Beta\Messages` in the Claude API PHP SDK**

`Anthropic\Messages` is the namespace that contains the message classes, such as `UserMessageParam`, in the PHP SDK release that uses API version `2026-10-21`. The beta equivalents are in `Anthropic\Beta\Messages`. That release gives each message role a class of its own, but the change leaves messages written as plain PHP arrays alone. An array message keeps the shape it had before the upgrade, and its `'role'` key is still required:

```php
$message = ['role' => 'user', 'content' => 'Hello, Claude'];
```